**A subagent entry that tracks the session agent's web configuration**

Agents listed for a Claude Managed Agents multiagent session can bring their own domain lists for `web_search` and `web_fetch`. One kind of entry brings none and simply follows the current web settings of the session's agent. It sits in the `predefined_agents` list under `subagents`, and it is written as:

```json
{"type": "self"}
```

Using Managed Agents requires the beta header `managed-agents-2026-04-01`.